How does a company built on AI decide what to ship next while the frontier keeps moving, and which earlier calls shaped it? Those two questions are the subject of a discussion with Shain (CFO Silvia), Madhav (Emergent) and Varun (Clay). The conversation is a Code with Claude session, and its title is "Building AI-native: what three founders bet on and what they'd change".